**Roots in the Model Context Protocol**

A root, in the Model Context Protocol (MCP), is a grant that gives an MCP server access to a particular file or folder on the user's local machine. Roots work as a permission system, telling the server which locations it may use. They also give Claude the context it needs to locate files.

The second role is easiest to see when roots are missing. Suppose an MCP server offers a `convert_video` tool that turns an .mp4 file into a .mov file and requires a path to a video on the local machine. A user types "convert biking.mp4 to mov format." The user knows the video is in their Movies folder, but Claude lacks that knowledge and has no way to search the whole file system. Claude would therefore call `convert_video` with nothing more than the filename, although the tool needs a path.

One workaround is to make users type the complete path with every request. That supplies the tool with its input, but it is unfriendly, since nobody wants to write out full paths each time. Roots remove the need: the user says "convert biking.mp4," and Claude finds the full path automatically.

Roots also narrow the search. File systems can be complex, with files scattered over many directories. Because Claude looks only in the approved directories, file discovery is faster.

The permission side depends on the server's developer. The MCP SDK does not enforce root restrictions automatically, so the server has to check requested paths itself.